Before adding a new tool to her workflow, Mei, a consultant who sets up Office environments for small businesses, likes to see everything it offers. She is looking at the plugin that helps deploy Claude's Office add-in and wants the full list of commands.

Claude for Microsoft 365 Install includes six commands:

```
/access-policies
/bootstrap
/consent
/debug
/entra-app
/export-data
```

The marketplace listing describes five of them. `/access-policies` builds the `access_policies` value that allows or denies add-in features. `/bootstrap` builds the bootstrap endpoint for per-user MCP servers, skills and dynamic config. `/consent` gives Azure admin consent URLs. `/debug` diagnoses deployment issues, and `/export-data` exports a copy of a user's add-in data before a machine is rebuilt. `/entra-app` is listed without a description.